# Advice column: a 3,000-agent workflow run on self-hosted Claude Managed Agents

**The letter.** "Our agent uses dynamic workflows to check a large repository, with one workflow agent for each of about 3,000 modules. The run ends in an error. Our self-hosted Claude Managed Agents server uses `store.backend: memory` and default limits. A colleague suggests one run per directory, which would mean 40 runs open together. Another wants workflows switched off until we decide."

**The reply.** The likely cause is `workflows.max_agents_per_run` (`CMA_WORKFLOWS__MAX_AGENTS_PER_RUN`). It caps the agents that a single run can start in total, its default is `1000`, and a run that requests more ends in an error. On `memory` you can raise it only to `2000`, which is still short. With `store.backend: postgres`, the maximum is `10000`.

Forty open runs in one session won't work on either store. `workflows.max_open_runs` (`CMA_WORKFLOWS__MAX_OPEN_RUNS`) accepts `1` through `10` and already sits at `10`, so the server refuses to start an eleventh. Three runs of 1000 agents each would stay within both defaults.

Expect far fewer than 3,000 agents to exist at the same moment. By default, a run has up to 64 agents at once (`workflows.max_live_threads_per_run`), and all the runs in a session share 128 (`workflows.max_live_threads`).

Be careful with the off switch. `workflows.enabled` is `true` by default, and changing it to `false` stops more than new runs: any agent that has workflows loses the ability to start sessions.